The author of a test-writing agent for a web agency signed in once from the terminal and expects the same sign-in to serve his coding assistant and his agent code. On one machine it does. On another, a different sign-in seems to be in use.

Claude Code and the Claude Agent SDK honor the same profile resolution as the Anthropic CLI (`ant`). A profile is the stored login that `ant auth login` creates, so that login normally serves all three tools.

One exception applies, and it needs two conditions together. The variable `CLAUDE_CONFIG_DIR` must be set, and the directory it names must hold a profile of its own, named `claude-code-` followed by eight characters. In that case Claude Code and the Agent SDK do not follow the shared resolution. On the odd machine, he should check whether `CLAUDE_CONFIG_DIR` is set and look in that directory for such a profile.